Spreadsheet models that hold highly sensitive data or regulated data call for proper controls before Claude works on them in Excel. Without those controls, such a model is among the uses that are not recommended for Claude for Excel, the add-in generally available to Pro, Max, Team, and Enterprise plans. The same list includes final client deliverables without human review and audit-critical calculations without verification.